Effort levels on the Claude API are not the same across all models. Effort sets how thorough the model is, and both the levels available and the default level vary from model to model and from generation to generation. For Opus 5.5, the default is medium. An application that moves to another model should confirm which levels that model offers and which one it uses by default.